`pricing`, the `gateway.yaml` block that sets contracted rates for a Claude apps gateway's spend meter, has two prerequisites. First, the gateway server must run Claude Code v2.1.227 or later, because earlier versions treat the key as unknown and reject it at boot. Second, the file must contain an `admin:` block, the section that enables spend limits. In v2.1.268 or later, a `managed:` block with at least one policy satisfies the second prerequisite instead.